Consider a question about one value buried in a crowded chart. The strongest results from Claude Fable 5.1 on inputs of this complexity come when it is able to look, cut out the relevant region, and confirm its reading by looking again, over as many rounds as it takes. This cycle of analyzing, cropping, and visually verifying is why vision work with Claude Fable 5.1 should come with tools to crop and zoom.